Getting vulnerability findings into existing systems is possible in two ways: export as CSV or Markdown for tracking and audit systems, or webhooks that deliver scan results to Slack, Jira or other tools. Recording a reason when a finding is dismissed lets later reviewers rely on earlier triage decisions. Scans can run on a schedule or be aimed at one directory of a repository. Anthropic added all of these features with the public beta release of Claude Security.